Google blocks a Claude Desktop user's sign-in to its remote MCP servers, such as BigQuery, when the project's consent screen uses the **External** user type, the app is still in testing, and the person isn't listed as a test user. When every user is in the organization's Google Workspace, **Internal** is the user type to pick. In a Claude Desktop deployment on third-party inference, a project lacking a consent screen gets one before the OAuth client is created, under **APIs & Services → OAuth consent screen** in the Google Cloud Console.